After Claude calls a custom retrieval tool through the Messages API, the application must send the findings back in citable form. In the Python SDK, `response.content` joins the `messages` list as the assistant turn, a user message follows, and a second `client.messages.create` call produces the answer. That user message holds a `ToolResultBlockParam` tied to the call (`tool_use`) by its ID, with a list of `SearchResultBlockParam` objects as content.

```python
from anthropic.types import SearchResultBlockParam, TextBlockParam, ToolResultBlockParam

messages.append({"role": "assistant", "content": response.content})
messages.append({
    "role": "user",
    "content": [
        ToolResultBlockParam(
            type="tool_result",
            tool_use_id=tool_use.id,
            content=[
                SearchResultBlockParam(
                    type="search_result",
                    source="https://docs.company.com/troubleshooting",
                    title="Troubleshooting Guide",
                    content=[TextBlockParam(type="text", text="First check the configuration settings.")],
                    citations={"enabled": True},
                )
            ],
        )
    ],
})
final_response = client.messages.create(
    model="claude-opus-5", max_tokens=1024, messages=messages
)
```